Suppose a harness rebuilds its system prompt on every Claude API call while using a model with preserved thinking, such as Claude Mythos 5.2, where each thinking block is bound to the `system` prompt, `tools` and messages before it. Diffing two neighboring captured requests describes the edit in the API's terms: `kind=system_changed; pattern=system_rerendered; sections=system; changed_validated=system.0`. That string is the verdict that accompanies a `MISMATCH` result from the script `prefix_diff.py`. Every consecutive pair gets either that kind of result or the other possible one, `MATCH`.